Detecting unusual usage, hosting memory stores, and securing the server fall to you once you run the Claude Managed Agents service yourself, as does everything else that the self-hosted sandboxes security model assigns to Anthropic. Trust separation changes too. A separate workspace and environment per boundary is not enough, because each trust level needs a whole deployment (servers, database, and sandboxes). Apart from those two differences, that security model holds for self-hosted Managed Agents.